**I wrote a subagent hook myself and I trust it. How do I get Claude Code's auto mode to respect its approvals?**

Relocate the hook into a settings file. Since v2.1.345, auto mode ignores an `"allow"` from `PreToolUse` and `PermissionRequest` hooks that live in a skill, command, or subagent, and moving the hook lifts that limit. If your organization blocks the hooks you define yourself, ask an administrator to put it in managed settings.

Two things change once it moves. The hook now fires on every matching call, even when its skill, command, or subagent isn't active. And any call it allows can bypass the classifier, which is the component that reviews actions for you in auto mode.